**Project chat missing after merging an imported project**

A project in Claude Desktop on third-party (3P) that opens without its project chat right after a merge may be waiting for a decision on imported instructions. Merging a same-name imported project displays its instructions in the existing project, but Claude doesn't act on them yet; it keeps to the project's own instructions. (Versions before 20.10192.0 instead delete the imported instructions when the existing project already has some.) To settle the review, find the notice on the project's page and either edit and save the text through **Review instructions** or accept it unchanged with **Use as is**.